**Worked example: reading Anthropic's comment-moderation results for a fine-tuned Claude 3 Haiku**

Anthropic reported on July 10, 2024 that it had fine-tuned Claude 3 Haiku to moderate online comments on internet forums, including identifying insults, threats and explicit content. The report accompanied the preview of fine-tuning in Amazon Bedrock, a feature that an update dated November 1, 2024 declared generally available.

**The method available to customers.** A customer begins with high-quality prompt-completion pairs, meaning the ideal outputs wanted from Claude for a given task. The fine-tuning API turns that data into a custom Claude 3 Haiku, which the customer tests and refines in the Amazon Bedrock console or API until it meets performance goals and is ready for deployment.

**The accuracy figure.** Classification accuracy improved from 81.5% to 99.6%, a gain of 18.1 percentage points. Applied to an illustrative batch of 1,000 comments, those rates mean 815 correct classifications before fine-tuning and 996 after, so errors drop from 185 to 4.

**The token figure.** Tokens per query were reduced by 85%. For every 100 tokens a query used before, it used 15 afterward.

**A related claim on cost.** Apart from this experiment, Anthropic says fine-tuning lowers costs and returns results faster in production deployments where Claude 3 Haiku can be used in place of Sonnet or Opus.